SSH connects fine for Lena, a backend developer, but Claude Code quits before it does anything on her team's new Linux server. Her colleague Omar sees the same thing on a Windows machine. Both are using SSH remote sessions in Claude Desktop.

The error is "A required sandbox isn't available": Claude Code exited as it started because it requires a sandbox that the host doesn't have. The card's details give the reason.

Lena's details say `dependencies are missing`. On a Linux host, the administrator checks the host first, then installs the sandbox dependencies, and has Lena send a message in the session.

Omar has to switch to a macOS or Linux host, because Claude Code reports no sandbox on Windows.

If the details suggest `Set sandbox.failIfUnavailable=false to allow unsandboxed execution`, neither follows it, because that switches the requirement off.